**Q: We already run our own search tool as an MCP server. Can the Claude Office add-in use that in place of its built-in web search, and would turning the built-in one off break code execution?**

It can, and code execution is unaffected. Listing `web_search` in the `disabled_features` manifest key removes the native web_search and web_fetch server tools, whose queries otherwise egress to Anthropic's third-party search provider. The web-search toggle that users see is removed as well.

```bash
disabled_features='web_search'
```

Pair this with `mcp_servers`, the key that lists customer-hosted MCP servers the add-in connects to directly, and attach your in-network search tool there. With native search disabled, the tool you attach is the one that gets used.